**The Quality Checklist for Python MCP servers**

Anthropic's anthropics/skills repository on GitHub contains a skill called mcp-builder, and one of its reference files is the Python MCP Server Implementation Guide. The guide explains how to build MCP (Model Context Protocol) servers with FastMCP, the high-level framework in the official MCP Python SDK. It closes with a Quality Checklist, meant to be run before a server is finalized.

The checklist has six groups: Strategic Design, Implementation Quality, Tool Configuration, Advanced Features (where applicable), Code Quality and Testing.

Implementation Quality opens with scope. The implementation should be focused, meaning that the most important and valuable tools have been built. Every tool needs a descriptive name and documentation, and the server's own name follows the pattern `{service}_mcp`, as in `github_mcp` or `stripe_mcp`:

```python
mcp = FastMCP("service_mcp")
```

Advanced Features is the one group whose heading carries the condition "where applicable". Its five items are context injection for logging, progress or elicitation; resources registered for appropriate data endpoints; lifespan management for persistent connections; structured output types such as TypedDict or Pydantic models; and a suitable transport, either stdio or streamable HTTP.

Testing comes last and has four checks. The server must run successfully when started with `python your_server.py --help`, all imports must resolve, sample tool calls must behave as expected, and error scenarios must be handled gracefully.